A logistics company's shipment assistant serves some customers through Amazon Bedrock and others through Microsoft Foundry. The team wants a declined request to move to another model in both places and asks where that's possible.

Client-side refusal fallback, in which SDK middleware retries a refused request on another model, fits. It's in beta on the Claude API, Amazon Bedrock (bedrock-runtime included), Claude Platform on AWS, Claude Models on Google Cloud (both Anthropic managed and Google managed), and Microsoft Foundry.

The supported models are:

- `claude-fable-5-2`, `claude-fable-5-1`, `claude-fable-5`
- `claude-mythos-5-2`, `claude-mythos-5-1`, `claude-mythos-5`
- `claude-opus-5-6`, `claude-opus-5-5`, `claude-opus-5`
- `claude-sonnet-5-6`, `claude-sonnet-5-5`
- `claude-haiku-5-5`

One limit depends on language: the PHP clients for Amazon Bedrock (`bedrock-mantle`) and Microsoft Foundry have no beta namespace, so a PHP service there needs a hand-written retry.